**Does the age of my Google Cloud project affect whether Claude Fable 5.1 rejects thinking blocks after a system prompt edit?**

What matters is when the project first used any Claude model there. On Claude Models on Google Cloud (Google managed), the 400 error for a failed prefix check applies to projects whose first Claude use was on or after August 31, 2026. Amazon Bedrock has the same cutoff, for AWS accounts that first used Claude on Bedrock on or after that date.

This rule covers Claude Fable 5.1, Claude Opus 5.5, Claude Sonnet 5.5, and Claude Haiku 5.5. An earlier start is no exemption: those accounts and projects can get either a 400 error or no error. With no error, the invalid thinking blocks reach the model and are billed.